During a board game night, players ask a rules referee app question after question. Each request carries the same long rulebook chapter so that Claude can quote it, and the developer sees cost and wait time repeat on every call.

Prompt caching on Claude Platform addresses this, and it works on `search_result` blocks, the citable passages that carry a source and a title. The developer adds `cache_control` to the block itself, next to `citations`:

```json
{
  "type": "search_result",
  "source": "https://rules.example.com/trading",
  "title": "Trading Rules",
  "content": [{ "type": "text", "text": "..." }],
  "citations": { "enabled": true },
  "cache_control": { "type": "ephemeral" }
}
```

The chapter is then cached for reuse across Messages API requests, which lowers cost and latency when players keep asking about it. Prompt caching's usual requirements still apply to a search result, including its minimum cacheable lengths, so the developer should check the chapter's size against them.